**The shared-project test for putting data into Claude**

The shared-project test is a single question for nonprofit staff who are in doubt about entering data into their organization's Claude account (Team or Enterprise): "would I be comfortable if a colleague saw this in a shared project?" A "no" means leaving the information out or stripping the identifying details first. Staff can apply it without legal training. It's meant for moments of doubt, alongside the specific guidance on donor, client and health data.